**Q: Is there a way to use AI to test our perimeter the way an outsider would see it?**

Yes. Anthropic's post "Preparing your security program for AI-accelerated offense" recommends what it calls autonomous external red-teaming. You point an AI offensive agent at your own perimeter from the outside, giving it no credentials and no access to your source code. Then you let it behave as an attacker would. It works out what is reachable, fingerprints what it finds (identifies what is running there), and attempts to chain those findings together into a foothold. The post lists this among the ways AI can help an organization reduce and inventory what it exposes to the internet.